Priya leads trust and safety at a secondhand furniture site. Her team has a long rules document about what sellers may post, and she wants to know whether software could apply it, without installing anything to find out.

Anthropic's claude-cookbooks repository on GitHub has a guide for this, titled "Content policy enforcement with Claude". It lives in `capabilities/content_moderation/` and shows how to turn a written content policy into rules that a program can enforce.

Priya should open `guide.ipynb` in that folder first. The notebook is fully executed, which means its outputs are already saved in it. She can read the results of each step without running any code, then decide whether to ask an engineer to try the pattern on her own policy.